`shared_line_group_number` names the Zoom Phone OAuth scopes for phone numbers on a shared line group. In the Zoom plugin's granular scopes reference (anthropics/knowledge-work-plugins), the write form belongs to "Assign phone numbers". The delete form is shared by "Unassign a phone number" and "Unassign all phone numbers", so both removal endpoints in the Shared Line Group table list identical scopes.

```
phone:write:shared_line_group_number:admin
phone:write:shared_line_group_number:master
phone:delete:shared_line_group_number:admin
phone:delete:shared_line_group_number:master
```